`linked_organization_spend_limit_reached` is the code that the Claude API uses to refuse customer-billed requests in Linked billing (beta) in three situations. The customer's spend through your app has reached their cap. Their organization has hit its own monthly spend limit. Or no credit on their account can pay. On `/v1/messages`, read it from `error.details.error_code`.